**I'm new to this plugin. When an advisor wants the source behind a CAIS citation, I figured Claude could just browse their CAISey threads to work out which session it was. Is that how Claude for Financial Advisors does it?**

That is not allowed. The CAIS cited-pages rules in Anthropic's Claude for Financial Advisors plugin tell Claude to take both the citation ID and the session ID from the document and never to look for either anywhere else. The wording is specific: "never list, read back or continue the advisor's threads to find one." The document already holds what is needed. The citation ID is in the bracketed citation, `[CAIS citation <citation_id>: <document>, page <pages>]`, and the session ID ends the session link for that citation's thread, `https://members.caisgroup.com/caisey/<session ID>`.